Using an MCP Server (a Model Context Protocol server) differs from calling a service's API directly in who writes the tool definitions. The MCP Server provides tool schemas and functions that are already defined. With direct API calls, the developer writes those definitions for Claude personally. For GitHub, that is the difference between connecting to a server that already holds a get_repos tool and implementing its schema and function by hand.